After finishing one task in Claude Code and moving to something unrelated, the old conversation would otherwise be re-read on every turn and counted toward your usage. Dropping that history before the new task removes the ongoing charge, and the command for it is `/clear`. If you may want the earlier work again, terminal sessions let you label the outgoing session at the same time. Typing `/clear oauth-migration` gives it that name, which makes it findable through `/resume`.